A hiking trail guide app has already created a KMS key for the Amazon S3 bucket that its Claude workspace will use. In a planning meeting, someone asks whether the workspace also needs an encryption key of the company's own before setup can continue.

Setup can go ahead without one. Customer-owned storage in Enterprise Frontier Safeguards (EFS, in beta) keeps a workspace's Sealed Safety Data in your bucket, and it doesn't require a customer-managed key for that workspace. Anthropic does strongly recommend one. A customer-managed key for the workspace is a separate thing from the bucket's own KMS key, so the key that the team already made doesn't settle the question. Before deciding, the team should read up on what a customer-managed key adds beyond the bucket's KMS key.